**`BetaComputerCursorPositionResult` and its text form**

`BetaComputerCursorPositionResult` carries the pointer's location out of a `cursor_position` call in the beta computer toolset of the Claude Python and TypeScript SDKs. Claude receives it as text in the form `X={x},Y={y}`. In this TypeScript driver method, `this.display` is your own desktop wrapper:

```typescript
protected override async cursor_position(
  ctx: BetaToolsetCallContext,
  input: BetaComputerCursorPositionInput
): Promise<BetaComputerCursorPositionResult> {
  const { x, y } = await this.display.cursor();
  return { x, y };
}
```

Two other tools also have a typed result. Both `screenshot` and `zoom` return `BetaScreenshotResult`, delivered to Claude as one image block.